When an agent proxy rule (a rule that decides the handling of a session's matching outbound requests) is removed, the Claude Compliance API logs which rule went away and which agent proxy profile held it. The rule's ID, like "apr_01HX...", is in `rule_id`, and the profile's ID, like "capp_01HX...", is in `profile_id`. Two more fields, `deleted_with_profile` and the optional `cascade_trigger_credential_id`, point to the cause. The activity type is `ccr_agent_proxy_rule_deleted`, and it is listed through `GET /v1/compliance/activities`.